**Q: I've got a blank SKILL.md open and no idea how to lay it out. Does Anthropic suggest a skeleton?**

It does. Anthropic's guide to building skills for Claude recommends a template with frontmatter (`name` and `description`), a top-level heading carrying the skill's name, and three sections:

```markdown
---
name: your-skill
description: [...]
---

# Your Skill Name

## Instructions

## Examples

## Troubleshooting
```

The template is meant to be adapted to your skill, with the bracketed parts replaced by your own content. In the full version, Instructions holds numbered steps, Examples holds common scenarios, and Troubleshooting holds error messages, with a note under each inviting you to add more entries as needed.